A bakery owner named Tomás has added the Small Business plugin to Claude and wonders whether he can now type a request and walk away to the ovens.

Using the plugin well is closer to delegating to a colleague, and it takes two moves. First, Tomás states the job in plain words, which lets Claude choose the right skill, meaning the set of instructions for that task. Second, he stays involved while the work is underway and reads whatever Claude stages before it goes out. If Claude drafts reminders for customers who owe him money, he checks them before they are sent. Claude acts as a collaborator that Tomás directs: the capability comes from Claude, and the intent and the judgment calls remain his.